After years away from studying, a translator named Sofia knows she does best when someone takes her through material slowly, one step after another, in a single sitting. The AI School by MakeBox plugin in the Claude marketplace has an entry suited to that. It is the second of two entries named school-mentor, and it is described as a "Patient AI-school mentor for AI School by MakeBox". It is meant for when a learner wants a guided session. The kinds of session named for it are choosing a path, studying a lesson step by step, starting a project, and preparing a question for the human teacher. Sofia could use one guided session to choose her path and a later one to study a lesson step by step.